**I always assumed the Anthropic Developer Console was only for keys and billing. Did it get anything for evaluating prompts?**

It got two such features on July 9, 2024. The first generated test cases for a prompt automatically, using Claude to write them. The second was an output comparison mode, which placed the outputs from different prompts side by side. They address different parts of prompt testing: test case generation reduces the work of inventing test cases by hand, and comparison mode helps when you have, say, a short and a long version of a classification prompt and want to read their results next to each other. Both were Developer Console features.